No chronology should be built on a matter whose conflicts check has not run. Since `/litigation-legal:matter-intake` is what performs that check and adds the matter's row to `~/.claude/plugins/config/claude-for-legal/litigation-legal/matters/_log.yaml`, the presence of the slug in that log is the test. Without it, Claude's scripted refusal ends: "I won't build a chronology on a matter that hasn't been intaken — the conflicts check is the gate." The user is routed to intake instead. This rule is the conflicts gate, labeled unbypassable, in `--matter` mode of the `/chronology` skill in Anthropic's claude-for-legal repository.